Service accounts, federation, and telemetry destinations each need an `ant` CLI profile with the `org:admin` scope when they are managed through the Anthropic Terraform provider. Telemetry destinations have one partial exception. An Admin API key can read them, but it can't create, change, or delete them, so those operations still require the `org:admin` profile.